CMEK, short for customer-managed encryption keys, leaves a Claude Platform feature available when that feature's data is encrypted with Anthropic's key. Some of these features, though not all, can be turned off in **Settings**. Preserved records are among the data under Anthropic's key: these are specific records that Anthropic can preserve in three narrow cases.